Four grader results end an outcome in Claude Managed Agents (beta): `satisfied`, `max_iterations_reached`, `failed` and `interrupted`. An outcome is a rubric-graded goal, and these results arrive on the `span.outcome_evaluation_end` event. They matter when two deliverables are to be built back to back in one session, since outcomes cannot overlap. A client waits for one of the four on the first goal, and only then starts the second by sending another `user.define_outcome`.